Most errors inside a computer toolset driver for the Anthropic Python SDK leave the run going: when a desktop tool raises `ToolError` or another exception, its text goes to the model. One kind of error behaves differently. A mistake in the developer's code, or in the options given to the beta toolset, propagates out and halts the run. The exception for that case is `ToolsetUsageError`.